**Which control decides my subagents' cache lifetime?**

*I assumed `ENABLE_PROMPT_CACHING_1H` forces an hour on everything in Claude Code, yet my settings have `"subagentPromptCacheTtl": "5m"`. Does the hour win?*

No. `ENABLE_PROMPT_CACHING_1H` asks for the one-hour lifetime on every request, but it ranks below your setting, so `"5m"` holds unless a higher control steps in. For Claude Code requests outside the main conversation (subagents, workflows, and background or helper requests such as compaction), the order is:

1. `FORCE_PROMPT_CACHING_5M`, above all others
2. `CLAUDE_CODE_SUBAGENT_PROMPT_CACHE_TTL`
3. the `subagentPromptCacheTtl` key, available in Claude Code v2.1.242 or later
4. `ENABLE_PROMPT_CACHING_1H`

To override the key for a single session, use one of the top two. A subagent's own frontmatter can also carry a lifetime value, which this list doesn't rank.